A special education co-teacher notices a helpful worked table in the teacher's copy of a math lesson and asks why it is missing from the student handout.

The omission follows a rule in the math reference of Anthropic's `k12-lesson-plan-creation` skill. Every math lesson must include at least one visual scaffold registered in `shared`: a `data_table`, a `number_line` or a `fill_table` organizer. The scaffold is pulled into the lesson plan with a teacher-facing rationale beside it.

Whether students also see it depends on what it is. A blank `fill_table` that students complete, or a `number_line` that they mark, belongs on the worksheet. A worked reference table that shows the operation or the answer structure is teacher-only, because "printing it gives away the thinking." The table that the co-teacher found is of the second kind.